# Planning memo: effort settings for a mathematics research assistant on Claude Fable 5.2

**To:** research tooling group
**Subject:** which effort level each stage gets

Our assistant calls Claude Fable 5.2 through the Claude API. Effort, the setting that controls how much the model thinks and how many tokens it uses, defaults to `high` for this model on the Claude API. We begin every stage there and shift up or down only after testing against our own evals.

One workflow can use several levels, and our proposal does:

| Stage | Proposed level | Reason |
|---|---|---|
| Framing the problem with a researcher | `medium` | Planning and iterating happen interactively. |
| Unattended literature and computation run | `high` | Effort goes up for the long part that nobody supervises. |
| Attempt at an open conjecture | `max` | Open-ended problems such as mathematics and scientific discovery are the most reasonable use of this level. |

The last row needs approval per attempt. `max` exists for measuring the model's ceiling and for the rare task where time and tokens don't matter. Its turns are slow, and it uses many more tokens than `xhigh`, the level just below it.

Several researchers asked us to lower effort so that summaries come out shorter. We declined, because effort has little influence on how long Claude Fable 5.2's responses are. Length and tone respond to prompting, so the summary stage will include an instruction like this:

```text
Summarize the result in one paragraph, in a plain and neutral tone.
```